Halfway through reviewing a colleague's notebook, a developer advocate wonders what standard a good opening or ending is supposed to meet. In the anthropics/claude-cookbooks repository, the cookbook-audit skill settles the order of work: "Always read `style_guide.md` first before conducting an audit." The skill marks this instruction as important, because the style guide contains the canonical templates and the good and bad examples that an audit refers to.

The guide offers detailed templates and examples in four areas. It covers problem-focused introductions with two kinds of learning goals, Terminal Learning Objectives (TLOs) and Enabling Learning Objectives (ELOs). It also covers prerequisites and setup patterns, the structure of core content, and conclusions that map back to the learning objectives. Reading it is step one of the skill's workflow, ahead of any checks or scoring.